"We use Bedrock" doesn't settle which Claude models can stream a progress line while they think. One route has a named model list plus a caveat that Claude 4.6 and earlier models might return a 400 error for the `thinking-display-titles-2026-12-01` beta header; that route is Amazon Bedrock (`bedrock-runtime`). The other, listed simply as Amazon Bedrock, covers "All models" and has no such caveat. Both offer the feature, thinking titles, as a beta on the Messages API.